**I went through the Request higher limits form on Claude Platform on AWS looking for a tier selector and found none. Where does that go? Also, can expected spend have cents?**

The form has no dedicated field for a usage tier or a spend cap. Write that need in the text field **What are you building, and why do you need higher limits?**. The same field holds your use case, your reason for needing more, and any token numbers that differ for one of the models you chose, since the peak token fields apply to each selected model.

**Expected monthly spend** takes a whole number of US dollars, so drop the cents: an estimate of $7,499.50 could go in as 7500.